**What happens when a request says nothing about tool calling**

Sending tool definitions to the Claude Messages API with no further setting leaves the decision with Claude: it may call a tool, or it may answer directly. Sending a request without any tool definitions means that no tool call can happen. Both outcomes come from the defaults of the `tool_choice` parameter. A request that provides tools gets `auto`, and a request that provides none gets `none`. Developers who want Claude to decide for itself therefore only need to fill in the top-level `tools` parameter, with no explicit `tool_choice` value.